To understand why a parking-permit agent was marked as risky, a city contractor's developer exports piles of transcripts and searches them for suspicious phrases. An hour later he still cannot tell which conversation caused the flag or what he should change.

The console for self-hosted Claude Managed Agents already links each result to its sessions. Risk detection, the feature that reviewed the agent, fills the **Risk detection** page with one row for each risk and agent after a check ends, placing high risk first. He selects the risk and then selects a session. The view that opens shows three things: the finding, the evidence, and a recommended fix. With those, he can judge the problem from the evidence and start from the suggested repair instead of guessing at search terms.